**Import path of the Anthropic SDK for Go**

`github.com/anthropics/anthropic-sdk-go/v2` is the path that brings the Anthropic SDK for Go into a Go source file. The `/v2` suffix is part of the path and has to be written out. Once imported, the package goes by the name `anthropic`, so its functions and types appear in code as `anthropic.NewClient`, `anthropic.MessageNewParams` and so on.

```go
import (
	"github.com/anthropics/anthropic-sdk-go/v2" // imported as anthropic
)
```